Removing old ERP rules from a Tres Finance organization takes a lookup, a confirmation and one mutation per rule. The lookup, `erp { customRules }`, returns the current rules, each carrying an `identifier`. The user must confirm before anything is deleted. Each chosen identifier is then passed to `mutation { deleteRule(identifier: "rule_id") { status } }`. Claude is given this procedure in Step 7 of `tres-erp-rule-suggestions`, the ERP rule mapping skill of the TRES Finance plugin for Claude Code.